An automation specialist at a freight company wants an agent on the Messages API to handle two systems. One is a modern booking service with its own API. The other is an old desktop scheduling program that can only be operated through its windows and buttons. He is tempted to have Claude operate both through the screen so that there is just one approach to maintain.

Computer use, a tool that Anthropic provides, is the fit for only one of them. It should be kept for software that has no other way in. The old scheduling program meets that condition, so computer use belongs there. The booking service has another way in, its API, so it does not call for computer use, and he can reach it through a tool that calls that API.